Omar, who administers Claude Code for a consultancy, used a variable inside an approved server address. He worried that a cloned repository could set that variable in its project settings and turn his approval into one for a different server.

When Claude Code matches entries in `allowedMcpServers` and `deniedMcpServers` against MCP servers, the two sides read separate environments. The server's configured value expands from the live process environment, like the rest of `.mcp.json`. A policy entry expands from a pinned environment, in Claude Code v2.1.219 or later, so a variable set in a project or user settings file cannot alter what an allowlist entry means.

One exposure remains: the entry takes whatever value the launching shell gives a variable it references. For entries he depends on for enforcement, Omar writes literal values:

```json
{ "serverUrl": "https://mcp.example.com/*" }
```